**Preventing `no domain is permitted` errors**

`no domain is permitted` is part of the `url_not_allowed` error text that every `web_search` or `web_fetch` call returns when an agent's combined `allowed_domains` lists have no domain in common. It occurs in multiagent sessions of Claude Managed Agents (beta). To avoid it, keep the `allowed_domains` of each agent listed in `predefined_agents` inside the `allowed_domains` of the session's agent. A listed agent allowing `docs.example.com` fits under a session agent allowing `example.com`, since a domain covers its subdomains.